Whether the pricing change of September 29, 2025 mattered to a developer depended on where that developer accessed Claude. Requests made on the Claude API were priced as before. The change applied to Vertex AI and to Amazon Bedrock, and Anthropic introduced it for those two platforms under the name global endpoint pricing.